Every Friday, the bookkeeper at a landscaping firm looks up supplier prices on several websites, opens an old desktop accounting program and clicks through its menus to enter the numbers. Jonas, the developer who supports the firm, wants Claude to take on this routine, but it mixes web pages, an installed program and on-screen menus.

Computer Use, Anthropic's set of tools that lets Claude interact with a full desktop environment, matches each part of the job. With it, Claude can access websites and browse the internet, which covers the price lookup. Claude can also interact with desktop applications such as the accounting program. Finally, it can perform tasks that require navigating a visual interface, like working through those menus. Jonas can therefore choose Computer Use for the whole routine.